Suppose an OpenTelemetry collector needs a token, and the telemetry comes from Claude Code cloud sessions in an Anthropic-hosted environment. Placing the token in the environment's variables exposes it to anyone who uses the environment, so it's tempting to reach for the environment's secret mechanism. That attempt fails, because the telemetry that Claude Code exports on its own behalf travels without the environment's network secret. Server-managed settings are the place to configure an export that needs a credential.